List Deployments, from the Claude API's Managed Agents beta, can be called with curl at `https://api.anthropic.com/v1/deployments`. The command sets `anthropic-version` to `2026-10-21`, sets `anthropic-beta` to `managed-agents-2026-04-01`, and sends the API key from the `ANTHROPIC_API_KEY` environment variable as a bearer token in the `Authorization` header. A successful call returns status 200 with a page of deployments.

```bash
curl https://api.anthropic.com/v1/deployments \
    -H 'anthropic-version: 2026-10-21' \
    -H 'anthropic-beta: managed-agents-2026-04-01' \
    -H "Authorization: Bearer $ANTHROPIC_API_KEY"
```